**Glossary: core terms of prompt caching on Claude Platform**

**Prefix.** The leading part of a prompt that a cache entry stores. It runs through `tools`, then `system`, then `messages`, and ends with the block designated by `cache_control`. An entry never holds one isolated block.

**Cache breakpoint.** The point where the cached prefix ends.

**Automatic caching.** One of two opt-in methods in the Messages API. A single `cache_control` field sits at the top level of the request. It works best for multi-turn conversations whose history keeps growing.

**Explicit cache breakpoint.** The other Messages API method. Here `cache_control` is attached to individual content blocks, which gives fine-grained control over exactly what is cached.

**Cache write.** What happens when no recent query has cached the prefix. Claude Platform processes the full prompt and stores the prefix once the response starts.

**Lifetime (TTL).** Five minutes by default. The clock begins when the request that writes or reads the entry starts, so generation time is spent from the same allowance. After a response that streams for 4 minutes, the next request on that prefix has roughly 1 minute left to begin.

**Refresh.** The renewal of an entry's lifetime each time its content is used. The renewal adds no extra cost.

**Cache hit price.** A multiple of the model's base input price, and the multiple depends on the model. The standard is 0.1x. Claude Opus 5.6, Opus 5.5, Sonnet 5.6 and Sonnet 5.5 use 0.05x. Claude Fable 5.2, Mythos 5.2, Fable 5.1 and Mythos 5.1 use 0.025x.

**Always-on caching.** The behavior of Managed Agents, where no opt-in exists to forget. Entries have a 5-minute lifetime by default, and the session's usage reports cache reads and writes.